**Standard data retention**, selected for a Claude workspace, resolves two problems with customer-managed encryption keys (CMEK), because a key needs a workspace that retains data. The first is an attach that is refused when the organization uses legacy zero data retention (Legacy ZDR). The second is a workspace that shows no **Encryption key** setting. In both cases, select this option for the workspace before working with the key.